**Questions learners ask after AI Capabilities and Limitations**

*Models keep improving. Will this Claude Academy course go out of date?*

The course expects models to keep changing, and it distinguishes what lasts from what moves. Its framework describes AI through four properties, and the shape of those properties stays stable and useful. The exact boundaries are the part that shifts as models get better.

*What should I do about the boundaries that move?*

Keep testing the edges. A line that you found on an earlier model may sit somewhere else on a later one, so the course advises continuing to probe for its current position.

*I already use the 4D Framework. Does the Capabilities and Limitations framework replace it?*

No. Claude Academy treats them as two sides of one system. The 4D Framework covers human competencies, and the four properties of AI account for what those competencies are responding to. Connecting the two frameworks is one of the stated goals of the course's final lesson, Next Steps, which also asks which of the 4Ds feels most immediately sharpened by what you learned.

*Where do I study the human competencies in depth?*

In Claude Academy's AI Fluency Framework & Foundations course, which is the natural next step for anyone who has not yet taken it. The division of labor is simple: AI Capabilities and Limitations gives the machine-side context, and AI Fluency Framework & Foundations goes deep on the human competencies that this context supports.